The test command that Ingrid's team passes around is written for Bash, but she builds accounting reports on Windows and works in PowerShell. She needs to check the company proxy for Claude Code from her own shell.

PowerShell has an equivalent one-token request to the LLM gateway. After setting `$env:ANTHROPIC_BASE_URL` and `$env:ANTHROPIC_AUTH_TOKEN` in the session, she runs:

```powershell
Invoke-RestMethod -Method Post -Uri "$env:ANTHROPIC_BASE_URL/v1/messages" `
  -Headers @{ "Authorization" = "Bearer $env:ANTHROPIC_AUTH_TOKEN"; "anthropic-version" = "2023-06-01" } `
  -ContentType "application/json" `
  -Body '{"model": "claude-sonnet-4-6", "max_tokens": 1, "messages": [{"role": "user", "content": "."}]}'
```

Some gateways expect keys in the `x-api-key` header. For those, Ingrid replaces the `"Authorization"` hashtable entry with `"x-api-key" = "$env:ANTHROPIC_API_KEY"`. The command reads shell variables, so values stored only in a Claude Code settings file are not enough.